The Clio plugin for Claude lets a user pick up an earlier conversation instead of starting over. Among the tools it provides, several have names that refer to conversations and their history:

- `continue_conversation`
- `list_conversation_history`
- `get_conversation_messages`
- `get_conversation_metadata`

The plugin brings Vincent, Clio's legal AI agent, into Claude and requires Clio Work.